The Slack plugin for Claude Cowork works on the conversations in a Slack workspace. Its marketplace listing says that users can surface insights from live conversations, synthesize channel activity, analyze discussions and identify key themes. The listing adds that they can draft structured updates directly within their team's collaboration environment, and that all of this happens without leaving their workflow.